Tool result clearing, used in a Claude API computer use loop, saves tokens and does not invalidate thinking. Its limitation concerns the request ceilings: a screenshot that has been cleared is still counted toward the API's limits on image count and request size. A long loop that clears results therefore still has to shorten its history in another way before reaching those limits.